# Reference card: the four credential types that the Claude Tag API can add to a Bundle

A Claude Tag Bundle can store secrets for outside services that Claude works with from Slack. The Claude Tag API, a beta for Claude Enterprise organizations only, adds them. The kind of secret in hand decides the type.

| Type | Secret that it takes |
| --- | --- |
| `bearer` | An API key or token sent in an HTTP header |
| `basic` | A username and password |
| `gcp_service_account_key` | A Google Cloud service account's key file |
| `oauth2_jwt_bearer` | A private key for the OAuth 2.0 JSON Web Token (JWT) bearer flow |

**Writing a `bearer` value.** The `auth` object carries a `headers` list, and each entry pairs a `name` with a `value`. The value is the whole header value, scheme included. In Python:

```python
auth={
    "type": "bearer",
    "headers": [{"name": "Authorization", "value": f"Bearer {secret}"}],
}
```

**A name that can mislead.** `oauth2_jwt_bearer` has OAuth in its name, but it applies when you hold a private key for the JWT bearer flow. A service that relies on an OAuth sign-in or a client secret fits none of the four rows. Connect it by adding a connector to the Bundle in claude.ai.

**Defaults of a new credential.** It works with every HTTP method, and it spans all paths of the hosts in `allowed_hosts` unless you send path prefixes.

**Warning.** Whoever can work with Claude in a place where the Bundle is attached can get Claude to use the credential, so limit the secret to the access that Claude's work requires.